**New to this. What goes into a tool definition for the Claude Messages API?**

A client tool, meaning one that your own code runs, is described in the `tools` array by three things. The `name` identifies it. The `description` is optional but strongly recommended. The `input_schema` is a JSON schema for the `input` the model will produce in `tool_use` content blocks. Here is a stock price lookup with one required string argument:

```json
[
  {
    "name": "get_stock_price",
    "description": "Get the current stock price for a given ticker symbol.",
    "input_schema": {
      "type": "object",
      "properties": {
        "ticker": {
          "type": "string",
          "description": "The stock ticker symbol, e.g. AAPL for Apple Inc."
        }
      },
      "required": ["ticker"]
    }
  }
]
```

Notice that the `ticker` property carries its own description in addition to the one on the tool.